Stream-handling code built for the Claude API meets the same format on Claude Platform on AWS. Code built for Amazon Bedrock `bedrock-mantle` does too. The exception is Amazon Bedrock `bedrock-runtime`, which streams with AWS EventStream, so an integration coming from there has to handle a different format. The format shared by the first three is SSE.